`kms:EncryptionContext:anthropic:compartment_uuid` is the condition key that holds compartment IDs in the sample KMS key policy for customer-managed encryption keys (CMEK) on Claude Platform on AWS. It appears in the crypto statement, `AllowClaudePlatformOnAWSCrypto`, next to a source ARN check:

```json
"Condition": {
  "StringEquals": {
    "kms:EncryptionContext:anthropic:compartment_uuid": ["<COMPARTMENT_UUID>"]
  },
  "ArnLike": {
    "aws:SourceArn": "arn:aws:aws-external-anthropic:*:<AWS_ACCOUNT_ID>:workspace/*"
  }
}
```

Replace `<COMPARTMENT_UUID>` with the workspace's compartment ID and `<AWS_ACCOUNT_ID>` with the ID of the AWS account that hosts your organization. The statement for `kms:DescribeKey` carries only the `ArnLike` condition.